**Q: I'm skimming the Claude Cookbook example that reviews fraud with MongoDB Atlas and Claude Managed Agents. What can that agent actually do? How many tools does it get?**

Six, all `"type": "custom"` entries in a Python `TOOLS` list:

- `verify_mandates` validates the signed AP2 (Agent Payments Protocol) Checkout and Payment Mandates.
- `get_transaction` fetches the record under review.
- `hybrid_search_similar_frauds` retrieves similar already-decided cases as precedent.
- `detect_fraud_ring` traces an account's sender-to-recipient chain.
- `record_decision` persists the approve or reject verdict with an audit event.
- `escalate` hands a risky case to a human reviewer.

The first five are data tools, each mapped to a host-side handler in a `HANDLERS` dict. `escalate` has no handler because it is routed to the human instead.